A university's desktop administrator is happy for staff to tell Claude once that it may tidy their Outlook categories during a job. She doesn't want that consent carrying over to next week's work.

In Claude Desktop 20.12914.0 or later, users can give lasting approvals for write tools of the local Microsoft 365 connector, such as **Allow for all tasks** or, in a Code session, **Always allow**. To limit an approval to one task or Code session, she sets `mcpWriteToolsAlwaysAllowEnabled` or `mcpPersistentAlwaysAllowEnabled` to `false` before devices update. Claude Desktop then doesn't use an **Always allow** that a user already gave in a Code session.

Neither key adds a prompt in Auto mode or bypass permissions mode. For a prompt before every call in every mode, she sets the tool to `"ask"` in the connector entry's `toolPolicy`.